When the notice that a Claude Security scan stopped says that safeguards stopped an agent, Claude does not try again; it ends with "No way on", the closing procedure for scans that cannot continue. Otherwise the scan is resumed by issuing its `Workflow` call a second time, keeping `name` and `args` unchanged and adding `resumeFromRunId: "<its Run ID>"` with the Run ID of the stopped call. Both rules are in `continue-scan.md`, a recipe of the Claude Security plugin for Claude Code.